Priya runs a small consultancy. For each client she opens a chat several times and asks for the same business plan to be examined from another angle, guessing each time which angles matter. A bakery and a software startup call for very different ones.

Her developer could automate this with the orchestrator-workers pattern from the Claude Cookbook's Python recipe of December 19, 2024. An orchestrator LLM studies the task, picks the useful angles and assigns each to a worker LLM. The recipe names three kinds of work where the pattern excels:

- Content generation that needs multiple perspectives, such as marketing, documentation and creative writing
- Analysis that benefits from different analytical lenses
- Problem-solving in which the way to decompose the problem depends on the problem itself

Priya's plan reviews belong to the second kind. The pattern involves multiple LLM calls, which add overhead.